An administrator who wants developers to keep the Enterprise Admin Console's hooks when using Claude Code in the terminal can require the sign-in with managed settings. With that in place, a developer who isn't signed in is refused a session on a cloud provider or a gateway, which closes the route of signing out to avoid the hooks. The requirement closes a second route as well, because Claude Code refuses to start as `claude --bare`.